Suppose a conversation on the Claude API runs for three turns and the developer wants each turn checked for changes that break prompt caching. Turn one has no predecessor, so it opts in to cache diagnostics with `null`. Turn two supplies the `id` returned by turn one, and turn three supplies the `id` returned by turn two. The application always keeps the newest response `id` and sends it with the next request. The field that carries it is `diagnostics.previous_message_id`, and it belongs on every turn, including the first.